Two engineers at a logistics firm are building the same dispatch assistant with the Claude Agent SDK, Priya in TypeScript and Owen in Python. Both want a dispatcher's follow-up message to land in the conversation that is already running in a persistent container. Owen tried to copy Priya's approach and found that the calls didn't match.

That mismatch is expected. In the long-running session pattern, where a persistent container maps each active session to a long-lived query, the two SDKs keep sessions open in different ways:

- **TypeScript Agent SDK:** use streaming input to add turns to an active session.
- **Python Agent SDK:** use `ClaudeSDKClient` to hold a session open across turns.

Priya therefore sends each new dispatcher message into the active session through streaming input, and Owen holds each of his sessions open with `ClaudeSDKClient`.